A span exported to an Anthropic OpenTelemetry destination can be capped at a set number of content bytes. Before delivering a span whose content runs past the cap, the API cuts that content down to the capped size. A destination with no cap of its own shows `null` and is bound only by the API's maximum. In the Anthropic Terraform provider, the cap appears as `traces.max_content_bytes` on the `anthropic_beta_telemetry_destination` data source.